**We have a Claude Console organization. Can we use project tags to split up our costs?**

Project tags aren't the feature for your organization type. They are a beta feature for Claude Enterprise organizations, where they label claude.ai projects with codes such as a cost center so that reports can group usage and cost by those codes.

In a Claude Console organization, the unit to break cost down by is the workspace. Use the Usage and Cost Analytics API to see cost for each workspace.